**Sorting findings by urgency and spotting deploys**

An on-call team has to decide what justifies waking someone, what can wait for working hours, and what only needs recording. It also needs an agreed way to tell whether a deploy is underway. Anthropic's On-Call Kit handles both in `templates/ONCALL.md` (repository anthropics/oncall-kit). The team writes its own definitions for two tiers, Page (any hour) and Business-hours ping, and whatever fits neither becomes a Morning log line. For deploys, the template asks the team to name a calendar, a channel, or the `deploys` capability binding as the place to look.